**Claude Slides and Claude Docs**

Claude Slides makes a deck, and Claude Docs makes a document. A Claude Slides deck can be presented in Claude, downloaded as PowerPoint or PDF, or exported to Google Slides. A Claude Docs document is one that a team reads, comments on and edits in place with Claude. Both are artifacts, work products created in a conversation and opened beside the chat, and on an Enterprise plan an organization Owner chooses which artifact kinds are on.